# Who can still read or change the AWS files on an SSH host

During a Claude Desktop SSH remote session on Amazon Bedrock, Claude is able to read the host's AWS files, and any other program under the user's account can modify them. File permissions aren't what limits Claude's writes. File-editing tools are stopped anywhere inside the AWS folder, though not in its parent folders. Sandboxed shell commands are kept from writing `config` and `credentials` where the sandbox runs, a protection not to count on when the session can write to that folder, as in a home-directory session. Both limits come from Claude Code's own check.